Headroom is an eval's ceiling minus its baseline score, which makes it the largest gain still available. When hill-climbing a Claude-powered app with `/claude-api hillclimb` (editing the app and re-running a fixed eval in rounds), headroom is compared with the noise floor, the half-width of the paired-difference confidence interval on the target metric. If the noise floor is the bigger number, the loop cannot show a real in-scope win, however good the changes are.